An engineering manager named Lin is preparing for a planning meeting and wants to know which services caused trouble recently and who is on call this week. She knows what she wants to ask but has no interest in learning an API to get it.

The Rootly plugin for Claude includes `ask`, which accepts questions in natural language about incidents, on-call, services and reliability data. It translates each question into Rootly API calls and returns a structured answer. Lin can phrase her question in plain words, for example asking who is currently on call for a team, and `ask` handles the translation into requests against Rootly, so she does not write any calls herself.